A code-review bot built on the Claude API clones whichever repository a pull request points to and pastes its `AGENTS.md` into the prompt as house rules. Any contributor can edit that file, and the reviewer using the bot would not expect it to take orders from strangers.

An instruction file that other people can change, such as `AGENTS.md` or `CLAUDE.md`, or stored memory, belongs only in a `tool_result` block when the user would not expect Claude to trust it. That includes the very first version.

Three placements are ruled out. A system message is wrong because Claude follows it as the developer's own instruction. The text of a user message is also excluded, and so is the top-level `system` field in new conversations. The bot can tell Claude to read the file with a tool, leaving the text out. Conversations already running need care, since moving the file out invalidates earlier thinking.